**Troubleshooting Claude Managed Agents sessions: symptoms and the feature to look at**

**"A tool call seems to be sitting there without running."**
Review the permission policies. These settings determine, for every call to a built-in, MCP or custom tool, whether it is allowed, is held for your approval, or is checked by the server. A call in the second category is waiting on you.

**"I want the agent to answer me during a long tool call."**
Look at async tools in Claude Managed Agents. Their purpose is to let tool calls run while the agent continues its work and replies to your messages.

**"One agent in my multiagent session has gone off track."**
Multiagent orchestration lets the session's agent delegate to subagents or workflows and consult an advisor model. Each participating agent has a session thread to work in. List the threads to find the one in question, stream it to watch its activity, and interrupt it if needed. Threads can also be archived.

**"The session did something unexpected and I can't tell how much it consumed."**
The Claude Console has a session viewer that shows what the agent did, and per-session usage totals report what it used.

**"The agent's deliverable falls short of what I asked for."**
Set an outcome. It states the result that the session should reach and carries a rubric. The checking is done by a separate grader, which measures the work against that rubric until the target is reached.

**"My interface shows response text only after it has been written."**
Read event deltas from the session event stream. They are live previews of the response text during generation.